Anthropic might audit the records a platform holds about a customer's eligibility for Enterprise Frontier Safeguards (EFS). The platform tells Anthropic that it has those required records, and that it determined eligibility according to the EFS terms, through one action in onboarding. That action is marking the customer's user profile as eligible, whether done in the Claude Console or through the API.